# Code review: the TypeScript UI module of an MCP App

A developer submitted this module for an MCP App, an interactive UI served by a Model Context Protocol server and rendered by a host. It shows the output of a server tool named `get-time`.

```typescript
import { App } from "@modelcontextprotocol/ext-apps";

const serverTimeEl = document.getElementById("server-time")!;
const getTimeBtn = document.getElementById("get-time-btn")!;
const app = new App({ name: "Get Time App", version: "1.0.0" });

getTimeBtn.addEventListener("click", async () => {
  app.connect();
  const result = await app.callServerTool({ name: "get-time", arguments: {} });
  const time = result.content?.find((c) => c.type === "text")?.text;
  serverTimeEl.textContent = time ?? "[ERROR]";
});
```

**Approved.** The import is right: UI code takes `App` from `@modelcontextprotocol/ext-apps`, and the instance is built with `name` and `version`. Calling `app.callServerTool()` from a click handler is also a proper use, since that method exists so the UI can start tool calls itself.

**Move `connect()`.** It currently runs on every click. Establishing communication with the host is a one-time step at initialization.

**Add `ontoolresult`.** The host pushes a tool result to the app, for example when the tool is first called and the UI renders. This module has no callback to receive it.

**Show progress.** Every `callServerTool()` call is a round-trip to the server, so the UI has to cope with latency. Updating the text before the `await` is one simple way.

Revised code, replacing everything after the constructor:

```typescript
app.connect();

app.ontoolresult = (result) => {
  const time = result.content?.find((c) => c.type === "text")?.text;
  serverTimeEl.textContent = time ?? "[ERROR]";
};

getTimeBtn.addEventListener("click", async () => {
  serverTimeEl.textContent = "Loading...";
  const result = await app.callServerTool({ name: "get-time", arguments: {} });
  const time = result.content?.find((c) => c.type === "text")?.text;
  serverTimeEl.textContent = time ?? "[ERROR]";
});
```